`web_search` and `batch` are the two rate limit group types with a single settable limiter type each in Claude Platform's Rate Limits API. Through Set Workspace Rate Limits, a `web_search` group takes only `tool_uses_per_second`, and a `batch` group takes only `requests_per_minute`. The rule for clearing, done by sending a `value` of `null`, is looser: any settable limiter type can be cleared on any `model_group`, `web_search`, or `batch` group. Claude Platform on AWS doesn't offer this endpoint.